Every time a photo-archive manager clicks "Override" on a blocked bulk delete, the app gets a 400 back. The developer had added the button to any tool call that did not go through.

Claude Managed Agents does not accept a confirmation for such a call. Under the `auto` permission policy the server can deny a call itself. The tool-use event then shows `evaluated_permission === 'deny'`, and `evaluation.evaluated_permission.reason_code` is `'high_risk'` or `'indeterminate'`. These calls never enter the confirmation flow: the agent gets an error tool result and the session keeps running, so nothing is waiting for the client. Sending `user.tool_confirmation` for one returns a 400.

The app should offer allow and deny controls only for events with `evaluated_permission === 'ask'`. For a server denial it can display the reason code as read-only information and keep reading the stream.